**Q: Sessions on our Claude Code self-hosted runners feel slow to start. How do I find which part is slow?**

The runner publishes three Prometheus histograms for startup time:

- `claude_code_self_hosted_runner_session_init_duration_seconds` covers the overall session init duration.
- `claude_code_self_hosted_runner_session_init_step_duration_seconds{step}` breaks init down by step: `connect`, `prepare`, `sources`, `branches`, or `launch`.
- `claude_code_self_hosted_runner_checkout_hook_duration_seconds{result}` times your `checkout` hook, by result: `ok`, `failed`, or `timeout`.

Begin with the overall histogram, then use the `step` label to locate the slow phase. The step histogram and the `checkout` hook histogram both require Claude Code v2.1.345 or later. Self-hosted environments are in public beta on Team and Enterprise plans.